**Troubleshooting Claude apps gateway on Amazon EKS**

Claude apps gateway is the private HTTPS endpoint through which signed-in developers' Claude Code sessions reach Amazon Bedrock. The entries below apply to the EKS track of Anthropic's AWS example, a working example for customer-managed infrastructure.

**Pods cannot reach the PostgreSQL database.** Two network conditions must hold. The cluster has to be on the same VPC as the rest of the deployment (`$VPC_ID`) to reach the RDS private endpoint. The `claude-gateway-db` security group also has to admit the cluster's pod or node security group, which replaces the ECS track's `$GW_SG`. While checking the cluster, confirm the other prerequisites: an IAM OIDC provider, the AWS Load Balancer Controller, and local copies of `kubectl` and `eksctl`.

**Secrets mounted at first, but rotated values never arrive.** If the Secrets Store CSI driver's AWS provider mounts the secrets, inspect the secrets policy. `GetSecretValue` alone is enough for the initial mount. Reconciling a rotation requires `DescribeSecret` too, so grant both actions.

**`/login` reports `Gateway hosts must be on your organization's private network`.** The hostname resolves to at least one public address. Annotate the Ingress with `alb.ingress.kubernetes.io/ip-address-type: ipv4` so the load balancer publishes no public-range AAAA records for the private-network check to reject.

**The gateway is healthy, yet developers cannot reach it from `/login`.** A running gateway is unreachable from `/login` until its URL is on each developer's machine. Use mobile device management (MDM) to deploy the full managed settings snippet to every device. That snippet includes `forceLoginMethod`, `forceLoginGatewayUrl`, and the `parentSettingsBehavior: "merge"` opt-in.